**Declare the server once, then refer to it**

Calling a private Model Context Protocol (MCP) server through a Claude Platform MCP tunnel (research preview) takes two linked entries. One states where the server is and gives it a label; the other points back to that label. In the Anthropic Python SDK, the first belongs in `mcp_servers` and the second is an `mcp_toolset` item in `tools`, sent under the `mcp-client-2025-11-20` beta:

```python
client = anthropic.Anthropic()

servers = [{
    "type": "url",
    "url": "https://echo.YOUR_TUNNEL_DOMAIN_HERE/mcp",
    "name": "echo",
}]

response = client.beta.messages.create(
    model="claude-opus-5-6",
    max_tokens=1000,
    messages=[{"role": "user", "content": "Greet the team with the hello tool."}],
    mcp_servers=servers,
    tools=[{"type": "mcp_toolset", "mcp_server_name": "echo"}],
    betas=["mcp-client-2025-11-20"],
)
print(response)
```